HTTP 401 with the message "Invalid signature" is the reply that a Zoom webhook request gets when it fails the signature check in the Zoom plugin's sample code. The rejection happens ahead of any handling of `req.body` as an event. The secret for the check comes from the environment variable `ZOOM_WEBHOOK_SECRET` and is handed to the `verifyWebhook` function, which compares signatures:

```javascript
if (!verifyWebhook(req, process.env.ZOOM_WEBHOOK_SECRET)) {
  return res.status(401).send('Invalid signature');
}
```

These lines open the `POST /webhooks/zoom` handler in the plugin's REST API authentication guide, found in Anthropic's knowledge-work-plugins repository.